After upgrading an inventory agent from Claude Sonnet 4.6 to Claude Sonnet 5.6 (`claude-sonnet-5-6`), a developer finds its reasoning log blank. Responses contain `thinking` content blocks, but the text inside them is empty. He considers filtering out these blocks before sending tool results back.

The blank text comes from a changed default in the Claude API. The `display` field of the `thinking` parameter sets what each block returns. It defaults to `"summarized"`, a summary of the thinking, on Claude 4.6 and earlier models. On Claude 4.7 and later models and on Claude Mythos Preview, it defaults to `"omitted"`, which leaves the block's `thinking` field empty.

To refill the log, he sends `thinking: {"type": "adaptive", "display": "summarized"}` in his Messages API requests. He drops the filter idea, because a `thinking` block goes back to the API even when its field is empty. Returning the response's `content` array unchanged covers this.